**Every repository in** is an option offered per GitHub account when granting repositories to Claude in Claude Tag admin settings. Selecting it covers the account's repositories, including ones created in that account later. Claude Tag asks you to confirm the choice with **Connect all**. Repositories granted through this option are always **Read and write** and can't be set to **Read-only**.